An operations manager at a nonprofit needs to hire a development associate and then get that person settled into the job. She turns to Claude Cowork for both parts of the work, the hiring and the onboarding. This situation is the example followed in Claude Academy's nonprofit hiring tutorial, titled "Hire and onboard a new team member with Claude".